**Q: I bounce between about five repos a day and want the same theme and default model in Claude Code everywhere. Where should that go? And will my coworkers end up with my choices?**

Put it in the user settings file, `~/.claude/settings.json`, which sits in the `.claude` folder of your home directory. Claude Code applies it to you in every project on that machine, so it suits personal preferences: theme, editor mode, default model and your own permission rules. For example:

```json
{
  "model": "claude-opus-5-5"
}
```

Your coworkers won't get any of it, since the user file does not reach a teammate's machine. It also doesn't reach a Claude Code cloud session, which runs on a different machine.